It seemed sensible to give the summarizing call its own short prompt, "You condense bookkeeping chats." On a small-business accounting assistant using `claude-fable-5-1`, that call now fails before any summary is produced.

A compaction request on the Claude API (beta, `compact-2026-09-04`) isn't exempt from the prefix check, which models with preserved thinking use to compare thinking blocks with the conversation behind them. The request runs that check on whatever thinking blocks it carries. A changed `system`, changed `tools` or an edited message can therefore fail the compaction request itself.

Send it with the conversation's usual `system` and `tools` and with the messages untouched. What happens on a mismatch is governed by `thinking.block_binding.prefix_mismatch_behavior`, which needs the `thinking-binding-controls-2026-08-01` beta header. With `"error"`, a failing block brings a 400 error saying it is bound to a different conversation.